A helpdesk product has an agent that knows about an external tool server, and the login for that server is already saved. The developer now needs each run to receive it, and PHP also complains that the class used to reference the agent cannot be found.

In Claude Managed Agents, credentials for an MCP server (the external tool server) live in a vault, and a session gets them through `vaultIDs` at creation. As for the missing class, `BetaManagedAgentsAgentParams` is in `Anthropic\Beta\Sessions`, not `Anthropic\Beta\Agents`. With Claude PHP SDK 1.0.0 or later:

```php
use Anthropic\Beta\Sessions\BetaManagedAgentsAgentParams;

$session = $client->beta->sessions->create(
    agent: BetaManagedAgentsAgentParams::with(
        id: $agent->id,
        version: $agent->version,
    ),
    environmentID: $environment->id,
    asyncTools: ['type' => 'enabled'],
    vaultIDs: [$vault->id],
);
```

`vaultIDs` is an array, so a session can attach one or more vaults holding credentials for the agent's MCP server URLs.